# Help desk reference: reading messages in Claude for Outlook

Support staff can sort many tickets about the Claude for Outlook add-in by the exact wording on the user's screen.

**"Connect your mailbox"**
Claude needs the mailbox for search, triage, and calendar, and no connection exists yet. Have the user select "Connect mailbox" and follow Microsoft's steps. If Microsoft requires admin approval, the user selects "Copy link for your admin" and passes the link to the Microsoft 365 administrator.

**"Couldn't connect to Microsoft Graph"**
Microsoft Graph is how the add-in reads mail and calendar data. The message has two possible meanings: mailbox access is still unapproved, or sign-in failed for a different reason. Have the user select Retry and finish the Microsoft sign-in if a window opens. Should the window read "Need admin approval", the Microsoft 365 administrator must approve access for the organization.

**"Claude is unavailable for this email" or "Can't check this email's label"**
The organization blocks sensitivity labels, and either this email carries a blocked label or Claude could not check its label. In such organizations, "Can't check this email's label" shows on received email until Microsoft Graph consent is granted, so confirm that the consent is in place.

**Failed messages or a missing model menu**
Ask whether the user connects through a third-party platform. On those platforms, Outlook supports fewer models than the Claude add-ins for Excel, PowerPoint, and Word.